Kofi has one afternoon to prepare before joining a project that automates Zoom from a server. Faced with dozens of reference files, he asks which few deserve his time.

The `build-zoom-rest-api-app` skill in the partner-built Zoom plugin (anthropics/knowledge-work-plugins) names three most critical documents for the Zoom REST API.

1. API architecture (`concepts/api-architecture.md`) is the foundation, called essential before making any API call. It covers base URLs and regional endpoints, `me` keyword rules, Meeting ID versus UUID double-encoding, ISO 8601 time formats in UTC versus local, and download URL authentication.
2. Rate limiting (`concepts/rate-limiting-strategy.md`) is labelled the most common production issue.
3. The meeting lifecycle (`examples/meeting-lifecycle.md`) is the most common task: complete CRUD (create, read, update, delete) with webhook integration, "the pattern most developers need first."